A Claude Messages API response can contain a summary of the conversation and then carry on answering from the reduced context. This happens when input tokens reach the configured trigger threshold: the server notices, summarizes the current conversation, stores that summary in a content block, and proceeds with the response. The block is a `compaction` block, and the beta feature that produces it is threshold compaction.